**Glossary: Claude Managed Agents terms as they appear in PHP code**

**`beta` property.** The entry point on the Anthropic PHP client for Managed Agents. Agents, environments and sessions are reached through `$client->beta->agents`, `$client->beta->environments` and `$client->beta->sessions`, and all three offer `create`.

**Environment.** The resource that a session names as the place it runs. In PHP, `$client->beta->environments->create` builds one from two named arguments: `name`, a string, and `config`, an associative array. The returned object carries an `id` of the form `env_...`.

**`config` array.** The description of an environment. Its keys are snake_case strings. A cloud environment with limited networking that allows package managers and MCP servers is written like this:

```php
$environment = $client->beta->environments->create(
    name: 'my-dev-env',
    config: [
        'type' => 'cloud',
        'networking' => [
            'type' => 'limited',
            'allow_package_managers' => true,
            'allow_mcp_servers' => true,
        ],
    ],
);
```

**Control plane.** The creating and updating of agents and environments. In the setup that Anthropic recommends, the CLI owns this work.

**Data plane.** The running of sessions against an agent ID that was stored earlier. Application code, here PHP, owns this part.

**`ant apply`.** The CLI command that syncs agent and environment definitions kept as version-controlled files. Using it is the recommended way to provision both resources. The PHP `create` call shown above covers situations where provisioning must be programmatic, and in production it sits in setup code.